**A GitHub repo attached to a deployment mounts under `/workspace` and uses the default branch unless told otherwise, right? I'm reading it back with `anthropic_beta_deployments`.**

Yes on both counts. In that data source of the Anthropic Terraform provider, `items.resources.github_repository` has three read-only attributes. `url` is the GitHub URL of the repository. `mount_path` is the mount path in the container, and it defaults to `/workspace/<repo-name>`. `checkout` is the branch or commit to check out, and it defaults to the repository's default branch. Of the three, `url` and `mount_path` are plain strings, while `checkout` is a nested attribute with its own schema.